"List every way we can keep this from getting expensive," reads the ticket assigned to a developer at a wedding-planning app. The app's vendor-matching and seating-chart agents run on self-hosted Claude Managed Agents, and the company is about to have their sessions reviewed automatically.

The feature in question is risk detection, which runs checks that review agent sessions, and two things limit what it spends. The first is scope: an administrator chooses which agents are reviewed and can select fewer of them. The second is a daily limit: checks stop at $2,000 USD of spend, calculated at list prices. The developer's answer to the ticket therefore has two lines. Agent selection is the control that an administrator adjusts, and the $2,000 USD daily limit is the point at which checks stop.